A new hire at a hotel group inherits a codebase that uses several Twilio products. Sending texts is only a small part of it. Other parts deal with phone numbers and with products he has never touched, and he wants to know whether a documentation helper for messaging would be of any use for those.

The Twilio plugin on the Claude marketplace reaches beyond messaging, calls and verification. Its listing states that it "Also covers Lookup, phone numbers, Flex, TaskRouter and Studio." Lookup, Flex, TaskRouter and Studio are names of Twilio products, and they fall within the plugin's coverage alongside SMS, WhatsApp, RCS, Twilio Email, voice AI agents and OTP (one-time password) verification.

After adding the plugin, he can ask about TaskRouter or Studio inside Claude or Claude Code, where the plugin supplies Twilio's docs and API specs.